The documentation copy of the Enterprise Frontier Safeguards (EFS) CloudFormation template exists so that reviewers can read each role's full policy. It is not deployable: where Anthropic's AWS organization ID belongs, it shows the placeholder `o-xxxxxxxxxx`, and a setup built from it fails "Test setup". The version to deploy is the file that the Claude Console supplies, and it should be deployed as it is, without edits.